**Our company is on Claude Enterprise. I copied a per-API-key filter from a friend's Claude Console script and it matches nothing. I thought both organization types shared one analytics API?**

They share the endpoints, parameters and response fields of the Usage and Cost Analytics API (beta), but some dimensions belong to one type. `api_key_id` applies only to Claude Console organizations, while `slack_channel_id` applies only to Claude Enterprise organizations. `model` and `actor` (the identity a request is attributed to) work for every organization.

A dimension that doesn't apply is normally `null` on every row, and its filter matches nothing, which is what you hit. A few return an error instead: `rbac_group_id`, `organization_id`, `claude_project_id`, project tags, and chat and session tags.